**What does good behavior look like under the claude-code-action Code of Conduct?**

The Code of Conduct in Anthropic's anthropics/claude-code-action repository on GitHub gives five examples of behavior that contributes to a positive environment. The first is showing empathy and kindness toward other people, and the second is respecting opinions, viewpoints and experiences that differ. Constructive feedback appears in both directions: giving it and gracefully accepting it. Someone who makes a mistake is expected to accept responsibility, apologize to those affected and learn from the experience. The last example is focusing on what is best for the overall community and not just for individuals.